**Keeping AI-answer visibility apart from referrals and conversions**

Visibility in AI answers can be assessed on its own instead of being merged with observable referrals, organic visits and conversions. A skill from Automations.app performs that separate evaluation and states its attribution windows clearly, adding denominator caveats and missing-source caveats. It is found in AI Search & SERP, a plugin listed on the Claude marketplace, where it carries the name `ai-search-referral-attribution`.